**Five wrong guesses about Anthropic's roles in your EFS bucket**

Role names invite assumptions. These corrections apply to the IAM roles in customer-owned storage on Amazon S3, part of Enterprise Frontier Safeguards (EFS, in beta).

**"The role that writes Transcripts can read them back."** It can't. `transcripts` writes under `transcripts/` and can list and permanently delete versions there, yet reading a Transcript is outside its permissions.

**"The `review` role reads Transcripts to do its job."** That role can't read a Transcript either. Its work covers Safety Cases in `review-cases/`, which it writes, reads and lists, plus summaries it writes to `review-summaries/` and Safety Notices it writes to `review-notices/`.

**"Because `review` can delete, our team's responses are within reach."** It can permanently delete cases, summaries and Safety Notices. Responses in `review-responses/` are different: the role reads and lists them, with no ability to write, change or delete one.

**"`maintenance` purges old versions."** It adds delete markers to objects under `slab/`, `media/` and `slab-manifest/` and never removes a version. Permanent deletion of versions under `media/` belongs to `media-erasure`, which lists that prefix, deletes there, and does nothing else.

**"All seven roles use the KMS key the same way."** There are four patterns:

- No key access: `media-erasure`.
- `kms:Decrypt` alone: `read`.
- `kms:GenerateDataKey` with `kms:Decrypt`: `ingest`, `maintenance`, `transcripts` and `review`.
- Those two and `kms:DescribeKey`: `verify`.